Prices, figures, and terms in a commerce agent's components come from server records, which the components are joined from, and the model is not to write those values itself. This applies to shopping and merchant agents modeled on anthropics/commerce-agents. The prohibition appears, with a reference to the commerce-ui-tools skill, on the "Do not" list of the commerce-builder plugin's commerce-architecture skill.